Paying 2.5 times the cost of `high` effort bought Claude Opus 5.5 about 1.4 more points on the SWE-bench Pro subset that Anthropic uses to compare coding cost and score. A developer who already runs Claude Opus 5.5 at `high` and wants a better score can weigh that small gain against the much larger spend. The effort setting that produced this result, in a single benchmark run, is `xhigh`.